The Zillow plugin for Claude has nine tools, which its Claude marketplace listing gives in this order:

- `calculateHomeAffordability`
- `get_rent_zestimate`
- `get_zestimate`
- `get_zestimate_history`
- `get_zestimate_info`
- `interestRateMortgagePaymentSimulator`
- `zillow_city_neighborhood_real_estate_information`
- `zillow_property_details_by_address_or_name`
- `zillow_property_search`

Two of the names are written in camel case, while the other seven separate words with underscores. The word "zestimate" in four of the names refers to Zestimate, Zillow's term for its estimates.